Amara copied a working script from one project to another, changed the address, and now her request is refused. The script calls Claude Code's experimental endpoint `POST https://api.anthropic.com/v1/claude_code/routines/{routine_id}/fire`, which starts a run of a routine, a saved configuration of prompt, repositories and connectors in Claude Code on the web. The status code tells her where to look.

A 401 `authentication_error` means the `Authorization` header has no bearer token, or the token does not match this routine. Each token belongs to one routine, so reusing the old project's token fits her case, and she needs a token generated for the new routine at claude.ai/code/routines. A 403 `permission_error` means the account or organization lacks access to the endpoint, which requires a Pro, Max, Ultra, Team or Enterprise plan with Claude Code on the web enabled. A 404 `not_found_error` means the routine does not exist.